An automated dependency bot opened a pull request on Kenji's C# inventory tool, moving its Claude library for Amazon Bedrock from 0.14.0 to 1.0.0. He usually merges these updates without reading them, and he wonders whether this one deserves more attention.

It does. Version 1.0.0 of the Anthropic C# SDK's Anthropic.Bedrock package was released on 2026-10-21 and added support for the new API version 2026-10-21. That same item was marked as a breaking change, which means existing code cannot be assumed to keep working untouched. The API version is named by a date, and here it matches the day the package shipped. Kenji should build and test his tool against 1.0.0 before merging. Anyone who needs API version 2026-10-21 from the Anthropic.Bedrock package got that support starting with 1.0.0.